An investor reviewing creator-economy startups is trying to tell whether an AI feature can win back customers who already left. Anthropic's case study of ChatPlace, an AI growth platform for Instagram creators, offers one data point. The case study reports 2x user growth in the two months after ChatPlace launched Virale, its AI content agent. Part of that doubling came from reactivation: users who had churned because of content creation friction came back once the agent existed. Virale was built with Claude Code and runs content production and publication from a single conversation, work that used to take five separate tools. The doubling is measured over the two months following launch.